An accounting startup's agent is converting invoice templates in a GitHub project when the developer generates a replacement token. He has the session's ID, but he never wrote down an ID for the repository attached to it.

With Claude Managed Agents, a mounted repository is a session resource that has its own ID, so the rotation takes two steps in the Ruby SDK (under `client.beta`). Listing the session's resources finds the ID, and an update sets the new token.

```ruby
listed = client.beta.sessions.resources.list(session.id)
repo_resource_id = listed.data.first.id

client.beta.sessions.resources.update(
  repo_resource_id,
  session_id: session.id,
  authorization_token: "ghp_your_new_github_token"
)
```

This update sends only `authorization_token`; neither `url` nor `mount_path` appears in it. The code takes the first listed entry as the repository. A session can hold other resources too, such as files or more repositories, and a memory store entry in the list has no `id`.